**Unconditional memory deletion on Amazon Bedrock**

To delete a memory regardless of its present content, a caller of the Claude API on Amazon Bedrock sends the beta Delete a Memory request with no hash condition attached:

```
DELETE /anthropic/v1/memory_stores/{memory_store_id}/memories/{memory_id}
```

Nothing is compared against the memory's `content_sha256` in this form, so the removal does not depend on what the memory holds at that moment. The behavior comes from omitting the optional query parameter `expected_content_sha256`, which would otherwise require a matching hash.